**Clicking through a desktop program or working through a website**

Consider two automation tasks for Claude on the Claude API. The first happens in a desktop environment and needs screenshots plus mouse and keyboard control, which points to the computer use tool. The second involves navigating to webpages, reading them, and interacting with them in a browser environment that you run, which points to the browser use tool. Either way, your application carries out the actions and returns the `tool_result`, because both are Anthropic-schema client tools.